# Briefing for applications that embed Anthropic Sandbox Runtime on Windows

**Subject:** offering `network.allowLocalBinding`, the setting that lets sandboxed commands reach services on the machine's loopback, in an application built on the Anthropic Sandbox Runtime (`srt`) library. Windows support is in alpha.

**Scope of the setting.** The key appears in each session's configuration, yet the mode it names belongs to the machine. Every session, in every application that uses the install, has to request the installed mode. As a result, two applications that need different values cannot share one machine.

**No changes at run time.** The mode cannot be switched for a single command, and `updateConfig()` cannot switch it either. Both attempts are refused in the same way as a session that asks for the wrong mode, with the code `wfp_loopback_mismatch`. Calling `reset()` and then `initialize()` checks the mode again.

**What to tell users.** The project's README advises an embedder that offers the setting to state the sharing limit in the place where the setting is offered. It also advises reading `wfp_loopback_mismatch` as "the machine is installed the other way" and not as a sign of a broken install.

**Who may supply the value.** The setting determines what sandboxed code can reach. For that reason the application should accept `network.allowLocalBinding` only from somewhere that the machine's user or administrator controls, and never from a project's own files. The same rule covers the decision to run `windows-install` with `--allow-loopback`, the flag that installs the open mode. The library has no way to tell where its configuration originated, so enforcing this rule is the embedder's duty.